The `morning-plant-pulse` skill in the Claude for Manufacturing plugin lists the requests that should trigger it. They include "run the morning pulse," "do the overnight report," "morning plant pulse" and "update the operations dashboard." The skill also applies when someone schedules the daily production run. In each case it runs the overnight chain that produces the plant's morning production report.